A developer at an office-computer reseller is sketching two-stage ticket sorting with the Claude API and wants a concrete layout to start from. A customer has just written in asking for money back on a monitor, and the developer wonders what path that ticket would take.

Anthropic's example hierarchical classifier, a tree with a classifier at each level, uses three top-level categories, each with its own sub-classifier:

- **Technical Issues:** Software Installation, Hardware Troubleshooting, Network Connectivity, and others.
- **Billing Questions:** Invoice Clarification, Payment Processing, and Refund Requests.
- **General Inquiries:** Product Information, Order Status, Partnership Opportunities, and others.

In this layout, the top-level classifier's job is to place the monitor ticket under Billing Questions. The billing sub-classifier then chooses among its three options, where Refund Requests is the match. A ticket about a dropped Wi-Fi connection belongs under Technical Issues, then Network Connectivity.